**Q: I'm in two Claude Console organizations under one email address. Do I have to log out and back in to change between them?**

You can switch while staying logged in, as long as the organizations are tied to the same email address. In the Claude Console:

1. Click your initials in the bottom left corner. This opens a menu listing all the accounts tied to the email address you're logged in with.
2. Select the account you want.
3. Look for the check mark, which indicates the active account.

The menu is based on your logged-in email address, so these steps cover Console organizations that share that address. The check mark tells you which organization you're currently working in.